**Q: I assumed that if I ask Claude to moderate a comment I'll get a paragraph of explanation back and have to dig the verdict out of it. Is that unavoidable?**

No, you can ask for the label alone. The moderation prompt in the Claude Cookbook recipe "Building a moderation filter with Claude" (published March 3, 2024) closes with this instruction:

```
Based on the guidelines above, classify this text as either ALLOW or BLOCK. Return nothing else.
```

Earlier in that prompt, the comment is supplied as `<user_text>{{USER_TEXT}}</user_text>`. You replace the `{{USER_TEXT}}` placeholder with the actual user-generated text and send the prompt through the Claude API. The response should then be either "ALLOW" or "BLOCK", which tells you how to handle the text under the guidelines you provided. The recipe's Python code runs this prompt on `claude-haiku-5-5`.